Every tool call that your application executes for a Managed Agents session can get its own OpenTelemetry span, provided two conditions hold. The tool has to be run by the SDK's session tool runner, and the SDK has to be the Anthropic SDK for Go, Python, or TypeScript. Under those conditions, each tool the runner executes is traced as part of Anthropic SDK tracing. Tools that the API runs for the agent are a separate case, reported through API tracing.